**Comparing two permission modes**

Deciding whether one Claude Code permission mode allows more than another comes up in agent view, a research preview: after `←`, a project-level `defaultMode` that outranks your originating session's mode is rejected. At the top sits `bypassPermissions`. Below it are `acceptEdits` and auto, an unusual pair because either one is treated as more permissive than its partner. Manual and `dontAsk` come next, and plan is the lowest. Claude Code calls this ordering permissiveness.